**Switched off my Claude API agent's lookup tool as an experiment and the eval score hardly budged. That means the agent is robust, right?**

Not for tuning purposes. It is a warning about the eval. When a score barely moves whether a mechanism is enabled or disabled, the eval is not measuring that mechanism. If your hillclimb (repeated rounds of changes scored against the eval) plans to improve the lookup tool, it would be pulling a lever the score does not respond to. A properly wired eval shows a drop with the tool off and shows the tool engaging in the transcripts with it on. The same reading holds for a memory store or an instruction file.